**Q: I keep running into "bedrock-mantle" and "bedrock-runtime", plus global versus regional. How do these relate for Claude on Amazon Bedrock?**

The first pair names two Bedrock endpoints, and it determines which ID a Claude model is listed under. The Amazon Bedrock ID is normally the one on bedrock-mantle. When Bedrock serves a model only on bedrock-runtime, the model is listed by its inference profile ID instead.

The second pair concerns routing and is offered for Claude Sonnet 4.5 and later. Global endpoints use dynamic routing. Regional endpoints provide guaranteed data routing. Bedrock also sets its own lifecycle dates for the Claude models it serves.